The owner of an online plant shop hears from customers whose checkout ended with the words "Something went wrong." They did not know what had failed or what to try next.

For this kind of text, the ux-copy skill in Anthropic's Design plugin gives a three-part structure: what happened + why + how to fix it. The skill's own example concerns a failed payment:

"Payment declined. Your card was declined by your bank. Try a different card or contact your bank."

Each sentence fills one slot. "Payment declined." says what happened. "Your card was declined by your bank." gives the reason. "Try a different card or contact your bank." tells the customer how to fix it. The shop owner can run `/ux-copy` with her current message to have it reviewed, and the same three slots apply to the other errors in her checkout.